The "Your role:" list in the AcmeBot system prompt, Anthropic's sample of role prompting for Claude, spells out what the chatbot persona actually does. Two of its items are duties:

```text
- Analyze technical documents (TDDs, PRDs, RFCs)
- Provide actionable insights for engineering, product, and ops teams
```

The first names the kinds of documents to work on, and the second names the output and the three teams it serves. A third item in the list concerns tone.